**Interview practice: the architecture of the Anthropic Java SDK**

*Interviewer: A project declares only `com.anthropic:anthropic-java`. Where is the code that actually does the work?*

It lives in two other artifacts. `anthropic-java` carries no logic itself. It depends on `anthropic-java-core` and `anthropic-java-client-okhttp`, and it exposes the APIs of both.

*What does each of those two contain?*

`anthropic-java-core` holds the core SDK logic and has no dependency on OkHttp, the HTTP library behind the default client. `anthropic-java-client-okhttp` is the one that depends on OkHttp, and it supplies `AnthropicOkHttpClient` and `AnthropicOkHttpClientAsync`.

*Is `AnthropicClient` tied to OkHttp, then?*

No. `AnthropicClient`, `AnthropicClientAsync` and their implementation classes come from `anthropic-java-core`, and every one of them can work with any HTTP client.

*Why divide one SDK for the Claude API into three pieces?*

The structure lets a developer replace the default HTTP client without bringing along dependencies that are no longer needed.

*Suppose a team keeps the default client but wants to tune TLS. What do you tell them?*

The builder does offer three HTTPS/SSL methods:

```java
AnthropicClient client = AnthropicOkHttpClient.builder()
    .fromEnv()
    .sslSocketFactory(yourSSLSocketFactory)
    .trustManager(yourTrustManager)
    .hostnameVerifier(yourHostnameVerifier)
    .build();
```

My answer for most applications would be not to call them. The system defaults contain special optimizations, and modifying these implementations can lose them.